**Q: Coming from the Claude API, where an API key was all I needed. Same deal for Claude Models on Google Cloud (Anthropic managed)?**

No. Google Cloud handles access, and requests carry a Google access token in an `Authorization: Bearer` header, with no `x-api-key` header. Have these ready before the first call:

1. A Google Cloud project with an active subscription and an Anthropic organization whose setup is complete.
2. The `roles/claude.user` IAM role, granted on the project to the identity that makes the calls.
3. Application Default Credentials for that same identity.
4. The project ID and the workspace ID, which starts with `wrkspc_`.
5. The gcloud CLI installed, if you're developing locally.

The role and the credentials both concern the calling identity, whether that is your own account or a service account.